**Q: Our team has no written playbooks, only a pile of old pages and alert threads. I assume we have to write the playbooks ourselves before Anthropic's On-Call Kit is any use?**

A: You don't. Drafting them is the job of Phase 1 (Mine) in the On-Call Kit's setup (anthropics/oncall-kit). Claude reads the last 30–90 days of resolved incidents, drawing on pager history, alert-channel threads and postmortems, and clusters them into failure classes. It drafts one reference file per class in `skills/triage/references/*.md` and seeds `lessons.md`, the file where incident learnings accumulate. It also proposes a routing tree in `ONCALL.md`, built from CODEOWNERS plus who actually responded. Your part is the gate: a human reviews every draft, and low-confidence entries stay marked.